**Decision guide: which built-in Claude Code mod should you read first?**

A Claude Code mod is a plugin of JavaScript or TypeScript functions, called hooks, that Claude Code runs in its own process when events happen. Before writing one, you can study working examples. The code for some built-in mods is public at https://github.com/anthropics/claude-code/tree/main/mods, and every entry there is a complete plugin that includes its hooks module and its tests. Pick one by what you intend to build.

**You want an interactive pane.** Read `diff`. It implements the `/diff` pane, binds its buttons to keyboard actions, and handles scrolling itself.

**You want a mod with a `userConfig` option, or one that supplies instructions.** Read `agents-md`. It loads `AGENTS.md` as project instructions, and it has a `userConfig` option you can use as an example.

**You want to enforce rules for an organization.** Read `sec-default`. This is the guard that protects what an organization manages from the mods a user installs, and it serves as a model for a policy-enforcing mod.

**You want to extend the mods API.** Read `telemetry`. The mods API is what a hook calls to act outside its own code, such as drawing, reading a file or calling a model. The `telemetry` mod is the model for adding a namespace to that API.

Only some built-in mods are published this way. For a built-in plugin you want to understand without reading code, open its details in `/plugin` to see what it does.